The Discover tab in Customize > Plugins is where members of a Claude Team or Enterprise organization browse available plugins. Plugins that an owner set to "Available to install" show up there for members to add themselves. Plugins set to "Installed by default" or "Required" appear in a member's list automatically. Members can't edit organization-managed plugins, a restriction that prevents conflicting changes to shared tooling.